Thirty minutes is the shortest expiration, and 48 hours the longest, that the Zoom plugin's cobrowse get-started guide lists for the JSON Web Tokens that customers and agents use to authenticate. A developer sets this limit through a required epoch timestamp in the token payload. In the Zoom Cobrowse SDK, that payload field is named `exp`.